After several weeks of building a mobile game's backend with Claude Code, Wen wants auto mode to understand the surroundings of the project. She is unsure where to begin describing them and would rather react to a proposal than start from a blank file.

Claude Code has a command for this: `/auto-mode-setup`. Anthropic's Claude changelog describes it as "a guided setup that teaches auto mode about your environment." It works in two steps. First it reads her project and her recent sessions in that project. Then it drafts `autoMode.environment` entries, which tell auto mode's classifier which repos, buckets, and domains she trusts.

Wen starts it from a session in the game project:

```
/auto-mode-setup
```

The result is a draft. If she accepts it, Claude Code writes it to `~/.claude/settings.json`.